**How to move a slow shell command out of the bash tool and make it async**

Suppose an agent on `claude-sonnet-5-6` transcodes videos by running commands through Anthropic's bash tool, and each job takes minutes. Async tools on the Claude Messages API would let the model keep working during a job, but the bash tool is an Anthropic-schema client tool, like the text editor, memory and computer use tools. Calls to those tools can't be async.

**Step 1: define a custom tool.** Add it to `tools` along with the wait tool:

```json
[
  {
    "name": "transcode_video",
    "description": "Transcode one video file. A job takes minutes.",
    "input_schema": { "type": "object", "properties": { "path": { "type": "string" } }, "required": ["path"] }
  },
  { "type": "wait_20261101", "name": "wait" }
]
```

Keep `transcode_video` defined. Only a custom tool that the request defines can have async calls, so a call whose tool has been removed no longer qualifies.

**Step 2: replace the tool runner.** The SDK's tool runner can't drive this flow. Its tool functions can't return a running result, and it answers `wait` with an unknown-tool error such as `Error: Tool 'wait' not found`. Call the Messages API from your own loop.

**Step 3: answer immediately with a running result.**

```json
{ "type": "tool_result", "tool_use_id": "toolu_01", "content": "Transcoding started.", "status": "running" }
```

**Step 4: outlast the turn.** The model may report progress and end its turn while the job runs. A loop that exits on `end_turn`, or that continues only `while stop_reason == "tool_use"`, would abandon the job. Wait for it to finish, then send its final `tool_result` for `toolu_01` in a new `user` message.